**Checkly MCP: which tools cover check results and performance?**

Six tools in Checkly MCP, Checkly's official MCP server in the Claude marketplace, deal with this area. For results, there are `list-check-results` and `get-check-result`. For statistics and performance, there are `list-check-stats` and `get-check-performance-summary`. For the assets attached to a check result, there are `list-check-result-assets` and `fetch-check-result-asset`. The names come partly in pairs, with a plural `list-` tool for several results or assets and a singular `get-` or `fetch-` tool for one. Test sessions have a separate set of tools, such as `get-test-session-result`.